**Questions and answers: turning Claude Code features off**

Every key on this page can go in any Claude Code settings file: user (`~/.claude/settings.json`), project (`.claude/settings.json`), local (`.claude/settings.local.json`) or managed (deployed by an organization).

*How do I stop people from cycling into auto mode?*
Set `disableAutoMode`. It takes auto mode out of the permission mode cycle.

*Which key removes background agents?*
`disableAgentView` covers both background agents and agent view.

*Does disabling bundled skills affect anything else?*
Yes. `disableBundledSkills` turns off bundled workflows too.

*Can I keep Claude Code from registering its link handler?*
`disableDeepLinkRegistration` prevents registration of the `claude-cli://` handler.

*Why did my custom status line disappear after I disabled hooks?*
`disableAllHooks` acts on three things at once: hooks, a custom status line, and a custom `@` file suggestion command.

*Is `disableArtifact` the right way to turn off the Artifact tool?*
No, that key is deprecated in favor of `enableArtifact`. A `false` value in any file switches the tool off, and no file can switch it on again:

```json
{
  "enableArtifact": false
}
```

*Can I block cross-session messages?*
Use `crossSessionInbound`. Refusing cross-session messages is one of its choices. The others are delivering them, or showing a notice while holding back delivery.